**Overwriting a same-type Claude Tag credential in place**

No deletion of the existing credential is needed to take over hosts and path prefixes in a Bundle when its type matches yours. Send the beta Claude Tag API, which only Claude Enterprise organizations can use, an update to that credential containing your secret, your settings and `null` for every unused optional field. A separate credential that you had been trying to update can be deleted. Look at the existing credential first, since another person's secret in it would be unrecoverable. This is the same-type response to the `409` code `credential_already_exists`.